**Read-only tools that skip the approval callback (TypeScript Agent SDK)**

An in-process MCP tool with `readOnlyHint: true` and an `always_ask` policy can be approved without `canUseTool` running. This happens in `plan` mode under two conditions: auto mode is available, and its plan-mode review is on. The auto mode classifier then handles the call and may allow it. `always_ask` tools lacking that annotation still go to the callback. Combining both hints in the last argument of `tool()` restores the callback for the read-only tool:

```typescript
{ annotations: { readOnlyHint: true, destructiveHint: true } }
```

Per-tool policies begin at Agent SDK v0.3.301 with Claude Code v2.1.301.